An operations analyst worries that one stray typo in a data list could blank every graph in a report going out before the market opens.

The S&P Global earnings-preview-beta report template (anthropics/financial-services repository) is built to contain that failure. Its stated rule is that a syntax error in one chart must not break the others. Each chart's data call therefore goes in its own `<script>` tag, wrapped in `try`/`catch`, with a `console.error` message naming the figure. Figure 3 shows the pattern:

```html
<script>
try {
  createRevGrowthChart('chart-rev-growth',
    ['Q1 FY25','Q2 FY25','Q3 FY25','Q4 FY25'],
    [6.0, 4.8, 3.1, 2.7]
  );
} catch(e) { console.error('Figure 3 error:', e); }
</script>
```

Figures 1, 2, 5, 6 and 7 each have a separate block of the same shape. When she edits chart data, she should keep the blocks separate.